# Code review: a Python client for Claude Compliance API activities

In this submitted Python code, `http_get` is the team's own helper, which sends a GET request and returns parsed JSON.

```python
def fetch(actor_ids, cursor=None):
    params = {
        "actor_ids[]": actor_ids,
        "activity_types[]": ["sso_login_succeeded", "sso_login_failed"],
        "exclude_activity_types[]": ["user_logged_out"],
        "limit": 10000,
    }
    if cursor:
        params["after_id"] = cursor.split("_")[-1]
    return http_get("/v1/compliance/activities", params,
                    headers={"anthropic-version": ""})
```

**Type filters.** `exclude_activity_types[]` cannot be combined with `activity_types[]`. The include list already limits results to two types, so delete the exclusion.

**Page size.** `limit` ranges from 1 to 5000, which puts 10000 out of bounds. Omitting it gives 100.

**Cursor handling.** Remove the `split`. The cursor is an opaque string whose format can change without notice, so pass the previous response's `last_id` unchanged as `after_id`. Paging backward works the same way, with `first_id` sent as `before_id`, and both follow the request's `order`.

**Version header.** An empty `anthropic-version` produces a 400 error, as does any version that is not available. Deleting the header would work here, since this endpoint falls back to `2023-06-01`, but some other Compliance API endpoints return a 400 without it. Set it explicitly.

**Actor filter.** `actor_ids[]` currently supports only `user_...` IDs, so callers must not pass API key IDs. They can list user IDs with `GET /v1/compliance/organizations/{org_uuid}/users`. The alias `user_ids[]` exists to match other compliance routes; sending both merges the two lists.

```python
def fetch(user_ids, cursor=None):
    params = {
        "actor_ids[]": user_ids,
        "activity_types[]": ["sso_login_succeeded", "sso_login_failed"],
        "limit": 5000,
    }
    if cursor:
        params["after_id"] = cursor
    return http_get("/v1/compliance/activities", params,
                    headers={"anthropic-version": "2023-06-01"})
```